**When one usage request doesn't return everything**

A query for Claude API token usage can span several pages. To collect the rest, keep the original parameters unchanged and add one more, `page`, whose value comes from the previous response. Two conditions end the process: the response says nothing more remains, or it supplies no value for the following page. In Anthropic's Admin Messages Usage API (`usage_report/messages`), those response fields are `has_more` and `next_page`. This Python helper builds the follow-up query from a parsed `response`:

```python
def next_params(params, response):
    if not response.get("has_more", False) or not response.get("next_page"):
        return None
    current_params = params.copy()
    current_params["page"] = response["next_page"]
    return current_params
```